**Does Claude search the web on its own?**

*I figured Claude Desktop would just look things up in the background whenever I ask about recent news. Is that how it works with Claude for Government?*

Not by default. First, web search has to be available: Claude can search for current information only if your organization has turned that on. When it is on, the default is that Claude asks before every search. It displays the search it wants to run, and you either select **Allow once** to let it go ahead or turn it down. If web search seems to be missing for you, ask your organization's owner. On Claude Desktop versions before version 4, choose Chat for web searches.